**Writing a Claude Code mod. When does a hook's `.catch` fire, and what does `$.env.set` give back?**

Both behaviors changed in Claude Code 2.1.301. A mod hook's `.catch` handler now runs only when the hook throws or times out. Events raised beneath the hook's own calls skip that hook, and they do so without asking its `.catch`.

As for `$.env.set`, the call a mod uses to set or unset a variable, it resolves with one of two shapes. You get `{}` once the variable is set or unset. You get `{ deny }`, which says why, when the write is not made. Checking for `deny` in the result tells your mod whether the write happened.